The shared company profile of the claude-for-legal plugins covers nine topics, according to the legal-builder-hub cold-start interview in Anthropic's anthropics/claude-for-legal repository: practice setting, company name, industry, what the company sells, size, jurisdictions, regulators, risk appetite and escalation names. If the profile exists, these should not be asked again. Questions tied to one plugin, such as playbook positions, review framework, house style and supervision model, remain with each plugin.